An analytics engineer named Keiko keeps adding hand-written lookups to her agent: one for orders by region, one for a weekly aggregate, another for similarity search. Every new question from the business means another handler, and she wants the agent to compose its own MongoDB queries.

For a Claude Managed Agent, the fit is a self-hosted MongoDB MCP server, which the Claude Cookbook's MongoDB Atlas recipe labels Path C. Keiko hosts the official MongoDB MCP server herself, puts it behind HTTPS, and registers it on the agent as an `mcp_toolset`. The wiring is the standard Managed Agents MCP and vault setup. The agent can then reach the full query surface, including `find`, `aggregate` and `$vectorSearch`, rather than a fixed list of queries.

The price is operational: she now has a server to run. A host-side custom tool (Path A) needs no standing server and remains the recommended default.